New hires at a drone photography startup need a small exercise showing Claude requesting several lookups at once, without touching production systems.

A request that should trigger parallel tool calls (several tool calls in one Claude API response) uses two tools and a question covering two cities. The Python script runs with `ANTHROPIC_API_KEY` set in the environment.

```python
client = Anthropic()
tools = [
    {
        "name": "get_weather",
        "description": "Get the current weather in a given location",
        "input_schema": {
            "type": "object",
            "properties": {"location": {"type": "string"}},
            "required": ["location"],
        },
    },
    {
        "name": "get_time",
        "description": "Get the current time in a given timezone",
        "input_schema": {
            "type": "object",
            "properties": {"timezone": {"type": "string"}},
            "required": ["timezone"],
        },
    },
]
messages = [{"role": "user",
             "content": "What's the weather in SF and NYC, and what time is it there?"}]
response = client.messages.create(
    model="claude-opus-5-6", max_tokens=1024, messages=messages, tools=tools
)
```

Each tool has `name`, `description` and `input_schema`, with one required string. More than one `tool_use` block in `response.content` confirms parallel calls.